# Dialogue: "Claude Code isn't using my shared library"

**Dana:** I asked Claude Code to update our app to match the shared utilities library, and the result ignores the library completely.

**Marco:** Before guessing, look at the transcript. Claude works through tools, which are capabilities it can invoke, like reading a file, editing, running bash or searching the web. Each tool call appears in the transcript, so you can see exactly what happened. Did it read anything from the library?

**Dana:** No. All of the reads are inside the app folder.

**Marco:** Run `/status`. Along with your account, model and version, it shows the working directory.

**Dana:** It's the app folder. The library is a separate directory beside it.

**Marco:** Then try `/add-dir`. It grants Claude file access to an additional directory.

**Dana:** Is that a one-time setup?

**Marco:** The grant is for this session, meaning this run of `claude` from launch to exit. After adding the directory, repeat your request and watch for file reads from the library in the transcript.

**Dana:** Those reads are showing up now. Suppose the problem had been my installation instead?

**Marco:** That's the job of `/doctor`, which diagnoses install and environment issues. I think of the two commands this way: `/status` tells you what you're running and where, and `/doctor` looks for problems with the setup.

**Dana:** And if neither one explains it?

**Marco:** Report it with `/feedback`, or its alias `/bug`. The report goes to Anthropic with session context attached.